**Getting oriented with Claude Code**

Someone new to Claude Code may want a definition of the tool, an explanation of how it operates, and the main workflows for putting it to use on real work. All three are taught on Claude Academy (academy.claude.com). They belong to the collection called Build with Claude, whose scope is Claude Code, the Claude API, and agents.